Negotiated discounts and AWS Marketplace private offers do not transfer automatically between Amazon Bedrock and Claude Platform on AWS. AWS stays the invoicing party after a migration, yet a pricing deal arranged for one offering does not carry over to the other on its own. To put commercial terms in place for Claude Platform on AWS, a customer works with its Anthropic account representative.